A sender allowlist gates inbound messages in a Claude Code channel, the MCP server that pushes events into a session. The server loads the permitted sender IDs from `access.json` or an equivalent store, checks each message against them before calling `mcp.notification()`, and drops the rest silently. In TypeScript:

```ts
const allowed = new Set(loadAllowlist())  // from your access.json or equivalent

// inside your message handler, before emitting:
if (!allowed.has(message.from.id)) {  // sender, not room
  return  // drop silently
}
await mcp.notification({ ... })
```

Channels are in research preview, and Team and Enterprise organizations must explicitly enable them.